MCP servers and gateways keep accepting a leaked agent identity key from self-hosted Claude Managed Agents until the new key set reaches them. Their owners should therefore fetch or paste that set immediately, confirm that every instance dropped the leaked key, and then revoke each session or credential issued for your tokens. On your side, publish a set containing a new key alone, clear the web host's cache, and restart all servers on the new key. Leave the leaked key out of `published_key_files`, and verify the switch in each server's logs, where the new key's ID appears as `signing_key_id`.